**Q: Writing a runbook for the tail end of a rollback. In what sequence should we bring idle cleanup back on self-hosted Claude Managed Agents?**

Use three steps, in this order:

1. **Check both conditions.** The deployment no longer runs 0.17.x or earlier, and your usual idle limit (7 days, for example) has passed since any database restore. If either check fails, leave cleanup off.
2. **Copy the session files that you want to keep.**
3. **Put back the limit that you wrote down.** That is `dispatcher.retentionDays` on Kubernetes or `CMA_SANDBOX_WORKSPACE_KEEP` on Docker Compose.

Step 2 has to come before step 3. Idle cleanup deletes the `/workspace` files of sessions idle beyond the limit, days with cleanup off count toward it, and deletion can happen within minutes of applying it.